An upload request can name a conversation that doesn't exist or that belongs to someone other than the uploader. Inference hooks file checks (beta, Claude Enterprise only) pass the AI security server the identifier the app supplied, which proves neither existence nor ownership, and send `null` when no session exists. A policy such as "accept files attached to this conversation" therefore rests on an unproven value. Keep rules off the file frame's `session_id`.